**Rules for a `tool_result` sent to `computer_toolset_20260801`**

A `tool_result` block reports the outcome of a tool call back to Claude. When the call came from a member of `computer_toolset_20260801`, such as `screenshot` or `left_click`, two rules apply on the Claude API. The result must echo the toolset's name with this field:

```json
"toolset_name": "computer"
```

Its content is also restricted to `text` and `image`. Integrations migrating from `computer_20251124` or `computer_20250124` need to add the field to every result that answers a member call.